`anthropic-workspace-id` names the workspace for a Claude API request, and its value is the workspace ID. An application built on the Anthropic Java SDK sets this request header under a specific condition: its API key is a personal key or a service account key, and that key is scoped to the organization. The Java SDK also has a per-request option for selecting a workspace, described under "Select a workspace" on the Developer API keys page.